# The `open_telemetry` Option in the Anthropic Python SDK

The Anthropic Python SDK gathers its OpenTelemetry tracing settings in one constructor argument of `Anthropic(...)`, named `open_telemetry`. The argument accepts two kinds of value. One is a dict, whose keys include `tracer_provider`, `traces` and `conversation_id`. The other is the value `False`, which switches spans off for that client.

A tracer provider is the OpenTelemetry object that produces spans, the records of individual operations. The `tracer_provider` key points a client at a particular provider. The `traces` key holds a nested dict, and `content_mode` belongs inside it rather than at the top level. Setting `content_mode` to `"content"` makes the client record content on its spans. In the following example, `provider` is a `TracerProvider` instance built earlier:

```python
client = Anthropic(
    open_telemetry={"tracer_provider": provider, "traces": {"content_mode": "content"}}
)

quiet_client = Anthropic(open_telemetry=False)
```

Here `client` uses `provider` and records content, while `quiet_client` emits no spans.

The option can also be changed after construction through `client.with_options(open_telemetry=...)`. This method returns a copy of the client, and the value that it receives takes the place of the entire option. No merge with the earlier value happens. A dict holding only one new key would therefore leave out the `tracer_provider` and `traces` settings shown above. The client exposes its current settings as `client.open_telemetry`, and unpacking them into the new dict carries them over:

```python
tagged = client.with_options(
    open_telemetry={**client.open_telemetry, "conversation_id": "conv_42"}
)
```

The copy `tagged` has the same provider and content mode as `client`, with a conversation ID added.